**Q: I've run quoting for years and I'm checking how claude-for-manufacturing handles suspicious actuals. A row marked `probable_standard` stays visible but gets demoted rather than deleted. Do I have that right?**

You do. In the plugin's consolidated dataset contract, an `operation_actuals` row with an `actuals_confidence` of `probable_standard` remains on the tab and is shown, but it is never ranked above a geometry-derived estimate. The contract's example is work order WO-87412, whose `confidence_reason` reads:

```
"0.1167 h/pc here vs 0.1173 h/pc on WO-87655 (0.6% apart); 7.00 min routing standard = 0.1167 h/pc (0.0% apart)"
```

A related rule covers setup time. When `actual_setup_hours` is null, the split between setup and run is unknown for that work order, and it is never re-amortized as if it were known.